**Which file holds a private, single-project MCP server**

Someone looking in a project's `.claude/settings.local.json` for a Model Context Protocol (MCP) server they added privately to that project is looking in the wrong place. That file, inside the project directory, is for Claude Code's general local settings. The server entry is in the home directory, in `~/.claude.json`, because Claude Code keeps servers there when they are added at the MCP scope named "local scope".